**Project and task tools in the Asana connector**

`get_project`, `get_projects`, `get_task`, `get_tasks` and `update_task` are project and task tools listed for the Asana connector for Claude. The connector appears in the Claude marketplace and connects Claude to Asana. Four of the five names begin with `get_` and come in singular and plural pairs, one pair for projects and one for tasks. The fifth, `update_task`, is the only listed name that begins with `update`.